**Clicks landing in the wrong place on a larger display**

A click that misses its target after you shrank the screenshots may be an unconverted point. Supported models such as `claude-opus-5-6` express positions as pixels in the screenshots they were given, and the beta computer toolset in Anthropic's Python and TypeScript SDKs forwards those numbers to your driver untouched. A `[640, 360]` from Claude reaches your method as `[640, 360]`. The fields affected are `coordinate`, `start_coordinate`, and the two corners of a `zoom` tool's `region`. Any adjustment to display pixels has to happen in your driver.